An employee who wants to look up pay or time off, get an answer to a policy question, submit an expense or manage a supported approval can do so while staying in Claude, provided the organization's entitlements and configuration make that capability available. These tasks are the ones that the Claude marketplace listing attributes to its Workday connector, which is named Sana from Workday.